**Enabled or disabled: representing customer-managed encryption keys**

Whether customer-managed encryption keys are on or off for a user profile is expressed by two variants in the beta Google-managed data controls of the Claude API, and the `type` field tells them apart. To set the `cmek` control, a developer uses `BetaGoogleManagedCMEKEnabledParams` or `BetaGoogleManagedCMEKDisabledParams`, the two members of `BetaGoogleManagedCMEKControlParams`. The control itself appears as `BetaGoogleManagedCMEKEnabled` or `BetaGoogleManagedCMEKDisabled`, and the union of those two is `BetaGoogleManagedCMEKControl`.